**Agent called my own tool. What event do I watch for, and what do I send back?**

In Claude Managed Agents (beta), a call to one of your custom tools appears as an `agent.custom_tool_use` event. Provided the call is allowed, your application answers it with a `user.custom_tool_result` event, which is the response to that custom tool call.

Two similarly named events are easy to pick by mistake. `user.tool_result` is only for sessions with `self_hosted` environments and supplies `agent_toolset` results. `user.tool_confirmation` approves or denies a call when a permission policy requires confirmation. For the actual output of a custom tool, the event type is `user.custom_tool_result`.